The tunnel certificate API is a beta API used by `setup`, the setup component of the MCP tunnel stack in Claude Enterprise. That stack connects private Model Context Protocol (MCP) servers to claude.ai. In a typical install, `setup` creates the proxy's server certificate and the certificate authority (CA) that signs it, and scheduled runs renew the certificate. There is one exception to the dependency: if you use your own certificates, the setup component does not use the tunnel certificate API.